Kwame is building a remote Model Context Protocol (MCP) server that pulls order data from a shop platform, and it needs each merchant's API key. His first draft has Claude show a small text box where the merchant pastes the key.

MCP elicitation lets a server ask the person using Claude for input during a tool call, either with a form that Claude builds from a schema or with a link that the person opens in their browser. For anything secret, such as a password or an API key, Kwame should use the link. The MCP specification forbids secrets in a form, and in a chat conversation Claude doesn't mask form fields on screen. On specification version 2026-07-28, his server sends a link request to an `https` page, and the merchant supplies the key there.